Claude Enterprise bought on AWS Marketplace shares a purchasing channel with Claude Platform on AWS, yet the two are separate products. The Enterprise offering is a claude.ai plan, meaning a plan for the Claude chat product, and it is not an API platform. Its management happens at claude.ai. Account and migration behavior for it differ from those of Claude Platform on AWS, and the Claude Help Center at support.claude.com covers them.